A developer whose Claude responses vary in layout from one request to the next can show Claude what a correct response looks like. Pasting a sample of the wanted result into the prompt gives Claude a concrete pattern to reproduce. A market intelligence prompt, for instance, can include one specimen competitor profile and ask for real companies to be written up the same way. This approach to output consistency is called constraining with examples.